**COOP and COEP headers for the Zoom Meeting SDK for Web**

`Cross-Origin-Opener-Policy: same-origin` and `Cross-Origin-Embedder-Policy: require-corp` (COOP and COEP) are the two HTTP headers that enable SharedArrayBuffer for the Zoom Meeting SDK for Web. SharedArrayBuffer in turn enables features such as 720p/1080p video and gallery view. A project built with Vite sets both headers under `server.headers` in `vite.config.ts`.

```typescript
// vite.config.ts
export default defineConfig({
  server: {
    headers: {
      'Cross-Origin-Embedder-Policy': 'require-corp',
      'Cross-Origin-Opener-Policy': 'same-origin',
    }
  }
});
```